What should a prompt say so that an agent stops farming out tiny jobs? A developer of a mobile banking app's codebase assistant faces this after watching it launch helpers to rename one variable and then launch another to check the rename.

Those helpers are subagents, secondary agents that receive delegated work. Claude Opus 5 reaches for them more readily than prior models, which multiplies cost and time on small tasks. An instruction with clear criteria addresses this:

```text
Delegate to a subagent only for large tasks that are genuinely independent and parallelizable, such as a wide multi-file investigation. Do not delegate work you can finish yourself in a handful of tool calls, and do not use subagents to verify or double-check your own work. If one subagent can complete the task, use one rather than several, and keep spawn counts low.
```

Under these rules, a broad search across many files qualifies for delegation and the rename does not.